A year-old admin credential is the first thing a developer at a marina-management company tries when wiring an event viewer for the berth-booking team. The call fails with "Insufficient scope: Activity Feed." The team's Claude Console organization, linked under a Claude Enterprise parent, accepted the Enterprise Frontier Safeguards (EFS) terms yesterday.

Console Admin API keys that predate the acceptance can fail this way, or with "Key not restricted to the organization." The fix is to create a new Console Admin API key now. It reads the Compliance API's Activity Feed, the record of events, for this organization. Being restricted to that organization, it cannot read the others under the same parent.

As a check, the developer calls the Admin API's Get Compliance Settings endpoint with the new key. `state.type` comes back as `enabled`, confirming the Compliance API is on.